**When Claude still guesses despite a tagged prompt**

A reply that begins "I'm assuming Text 2 is the new policy" shows Claude guessing which of two returns policies it was asked to summarize. A guess like this can be right on one run and wrong on another. It can happen on Claude Platform even when the prompt uses XML tags (angle-bracket labels), if the names mark only boundaries and say nothing about contents. Generic names such as `<text_1>` and `<text_2>` have this weakness, whereas `<new_policy>` states what it holds.